**So in Anthropic's investment guide, Claude reviews the diligence file after committee and the partner no longer needs to? That's how a colleague explained it to me.**

Your colleague has the timing and the partner's role wrong. In Anthropic's guide "The AI Investment Firm," the diligence check happens before an idea or a deal reaches committee. Claude reads the associate's diligence file against two references, the firm's checklist and its past deals, and lists what is missing, thin or unsupported. The partner still reviews the file. The guide says the partner's review starts from the list Claude produces.